Marisol maintains a logistics company's billing service. She asked Claude Code to run four coordinated sessions on a refactor, then spent the next half hour approving the same routine operations again and again.

She is using agent teams, an experimental Claude Code feature that is disabled by default and turned on by setting `CLAUDE_CODE_EXPERIMENTAL_AGENT_TEAMS=1` in `settings.json` or the environment. One session acts as the team lead, and the other sessions, called teammates, work independently in their own context windows.

To get fewer permission prompts from teammates, Marisol should pre-approve common operations in her Claude Code permission settings. The order matters: the approvals go into the permission settings first, and she asks the lead to spawn teammates afterward. A practical start is to note which operations kept prompting during this run and pre-approve those before the next one.